**Filling in the provider form**

Raj has created a workload identity pool so that Claude, working in his startup's Slack, can call Google Cloud APIs. Google now asks him what kind of provider to add, which issuer it trusts, and how to translate token fields into a Google identity.

For a Claude Tag Google Cloud identity connection, he creates an OpenID Connect (OIDC) provider in the pool with these settings:

| Setting | Value |
| :- | :- |
| Issuer URL | `https://identity.anthropic.com/agents` |
| Attribute mapping | `google.subject` = `assertion.sub` |

The mapping makes the token's subject, which names his organization and one agent (Claude's identity in one Slack channel), the Google subject. Raj also sets an attribute condition on `assertion.sub`, since without one, agents of every other Claude Tag organization could authenticate to his pool.